While livestreaming work on a C# tool for tabletop-game campaigns, a developer briefly shows his GitHub token on screen. He generates a replacement at once, but an agent is still busy in a session that was given the old one, and he does not want to discard its progress.

GitHub access in Claude Managed Agents (beta) lets him rotate the token on the existing session. A mounted repository is a session resource, and updates address it by its `id`, spelled `ID` in C# and Go. That value is available in two places. The session creation response returns it, and so does this request:

```
GET /v1/sessions/{session_id}/resources
```

In C#, that request is `client.Beta.Sessions.Resources.List()`. With the `ID` in hand, a value like `sesrsc_01ABC...`, he updates the resource with the new authorization token. The token itself is not echoed in API responses.